**Claude's Home Screen widgets on iPhone and iPad compared with Android**

A changelog entry dated December 14, 2026 announced that the Claude app could make a personal Home Screen widget on request. The beta covers both Apple and Android devices, with differences in version requirements and in what a later update named.

| | iPhone and iPad | Android |
|---|---|---|
| Status | Beta | Beta |
| Operating system | iOS 26.4 and later | Android 12 and later |
| Plans | Pro, Max, Ultra | Pro, Max, Ultra |
| Named in the December 21 update | Yes | No |

On both platforms the feature is listed for individual accounts, and the rule about access is the same. A widget can use a connector or websites and can ask Claude after the user allows access, and it keeps those abilities when the Claude app is closed.

The platforms part ways in the update of December 21, which addressed iPhone and iPad. It announced that owners of those devices could add a Claude-made widget to the Lock Screen. It also said that a widget's main action, such as logging a glass of water, could be run from Control Center, from a Lock Screen button, or from the Action button. Android was not mentioned in that update.